Ana publishes a scheduling add-on for Zoom. She wants to automate two chores: replacing her app's secret credential with a fresh one, and sending alerts from the app. Many permissions she has seen end in `:admin`, so she is about to append that suffix to both.

She should not. The Zoom plugin for Claude, in Anthropic's knowledge-work-plugins repository, lists OAuth scopes (permission strings) per endpoint in `granular-scopes.md`, and two Zoom Marketplace App endpoints appear there with only a scope that lacks the suffix:

```
Rotate client secret      marketplace:update:client_secret
Send app notifications    marketplace:write:notifications
```

Neither row shows an `:admin` variant. Other Marketplace rows differ: "List apps" has only `marketplace:read:list_apps:admin`, and "Get information about an app" has both forms. Ana requests the two strings exactly as written, noting that rotation is an update scope and notifications a write scope.